Searching an internal activity viewer for "Q3 forecast" used to turn up the matching upload in Claude. Now it finds nothing, and even a fresh pull of old records shows blank names.

The viewer reads the Compliance API Activity Feed, which stopped returning file names, project document names, and artifact titles on September 24, 2026. The `filename` and `title` fields on file, project document, and artifact activities became always empty or omitted. The change also reached backward to activities recorded earlier, which explains why re-fetching history doesn't help.

Names remained reachable by a second step. The activity carries an ID, and a Compliance Access Key with the `read:compliance_user_data` scope can look up the name or title by that ID. The viewer should tolerate both an empty field and a missing one, then resolve names through that lookup.